A ski resort's snow-report service needs a dashboard of token usage. Its developer plans to turn on verbose output in the Anthropic TypeScript SDK and pull the numbers out of the log text with regular expressions.

That plan rests on something unstable. Every log message from the SDK is intended only for debugging, and both the format and the content may change between releases, so a pattern that matches today could stop matching after an upgrade.

The response object carries the data in typed form. The `usage` property gives the exact usage of a request, and `_request_id` holds the value of the `request-id` header:

```typescript
const message = await client.messages.create({
  max_tokens: 1024,
  messages: [{ role: "user", content: "Summarize today's snowfall." }],
  model: "claude-opus-5-6"
});
console.log(message.usage);
console.log(message._request_id);
```